**Refuse, don't clamp, a point outside the screenshot**

Suppose your desktop driver returns 1280x720 screenshots and receives a coordinate beyond those edges. Moving it to the nearest valid pixel would produce a click at a spot Claude didn't choose, so the call should fail with a message like `[x, y] is outside the 1280x720 screenshot`. In the beta computer toolset for Claude's computer use tool, the way to refuse is `ToolError`: raise it in the Python SDK (`anthropic.tools`) or throw it in the TypeScript SDK.

```typescript
import { ToolError } from "@anthropic-ai/sdk/helpers/beta/toolsets";

// width and height are the screenshot's size
if (x < 0 || x >= width || y < 0 || y >= height) {
  throw new ToolError(`[${x}, ${y}] is outside the ${width}x${height} screenshot`);
}
```